Audition requests reach a community theater as chatty messages, and its Ruby casting app needs the actor's name and desired role in fixed fields. The developer has spent twenty minutes hunting for the class that is supposed to wrap her schema.

She doesn't need one. Structured outputs, which makes a Claude response follow a JSON schema, takes a raw schema in the Claude Ruby SDK as ordinary nested hashes. `client.messages.create` accepts `output_config:` next to `model:`, `max_tokens:` and `messages:`, with a `format` hash holding `type: "json_schema"` and the `schema`:

```ruby
client = Anthropic::Client.new

response = client.messages.create(
  model: Anthropic::Model::CLAUDE_OPUS_5_6,
  max_tokens: 1024,
  messages: [
    { role: "user", content: "Extract the details: Priya Nair hopes to read for Viola." }
  ],
  output_config: {
    format: {
      type: "json_schema",
      schema: {
        type: "object",
        properties: {
          actor: { type: "string" },
          desired_role: { type: "string" }
        },
        required: ["actor", "desired_role"],
        additionalProperties: false
      }
    }
  }
)
```

Every object in the schema needs `additionalProperties: false`, and unsupported schema features produce a 400 error.